**Naming guide: short and long prefixes in the Zoom Video SDK for Linux**

Most class names in the Zoom Video SDK for Linux begin with `IZoomVideoSDK`, but several categories mix in names with only an `I` prefix. Going through five categories shows where the shorter names fall.

**Session and messages.** The long prefix appears on `IZoomVideoSDKChatMessage` (chat message), `IZoomVideoSDKSessionDialInNumberInfo` (dial-in info) and `IZoomVideoSDKPhoneSupportCountryInfo` (phone country info). Both transcription classes are short: `ILiveTranscriptionLanguage` for the language and `ILiveTranscriptionMessageInfo` for the message.

**Subsessions.** Short names are the majority in this category: `ISubSessionKit`, `ISubSessionUser` and the help request handler `ISubSessionUserHelpRequestHandler`. `IZoomVideoSDKSubSessionParticipant` keeps the long form, as do `IZoomVideoSDKSubSessionHelper` and `IZoomVideoSDKSubSessionManager`, which are grouped with the helpers.

**Devices.** Camera, microphone and speaker are `IZoomVideoSDKCameraDevice`, `IZoomVideoSDKMicDevice` and `IZoomVideoSDKSpeakerDevice`. The virtual background item is the short one, `IVirtualBackgroundItem`.

**Canvas and actions.** `IZoomVideoSDKCanvas` is the video/share canvas and `IZoomVideoSDKShareAction` is the share action, while the monitor list builder is simply `IMonitorListBuilder`.

**Streaming.** Every name here is long: `IZoomVideoSDKIncomingLiveStreamHelper` for an incoming live stream, then the broadcast classes `IZoomVideoSDKBroadcastStreamingController`, `IZoomVideoSDKBroadcastStreamingViewer`, `IZoomVideoSDKBroadcastStreamingAudioCallback` and `IZoomVideoSDKBroadcastStreamingVideoCallback`.

The settings helpers are equally uniform. They are `IZoomVideoSDKAudioSettingHelper`, `IZoomVideoSDKVideoSettingHelper` and `IZoomVideoSDKShareSettingHelper`, each with the singular `Setting`, plus `IZoomVideoSDKTestAudioDeviceHelper` for testing audio devices.